**Does a background command die when Claude Code finishes answering?**

*Q: I've always assumed that once Claude Code gives its final response, anything it launched in the background gets killed. Right?*

Not in most cases. It depends on who launched the command. If the main conversation or a background subagent started it, the command outlives the final response and continues until it exits, someone stops it, or it hits its time limit.

The exception is a foreground subagent. (A subagent is a helper agent with its own context window that Claude spawns for a task.) Its background commands end along with its run, regardless of whether that run finished, failed, or was interrupted. A watch build launched by a foreground subagent is therefore gone once that subagent is done.